The only lawyer at a software company drafts customer agreements on Monday and reviews cloud vendor contracts on Tuesday. He needs positions for selling and for buying.

In Anthropic's Commercial Counsel plugin (`commercial-legal`, in anthropics/claude-for-legal), choosing both sides in the cold-start interview means two passes. The skill builds the sales-side playbook first, since it is usually the smaller surface, being mostly the company's own paper. He then builds the other with:

```
/commercial-legal:cold-start-interview --side purchasing
```

After the first pass his practice profile reads `**Active side:** sales`, with a note that purchasing is still pending. It changes to `**Active side:** both` only once both sides are populated. The configuration holds both playbooks, and the review skills ask which side a contract is on when whose paper it is doesn't make that obvious.